**Q: Is there anything that hunts for Claude API savings automatically? I'd rather not test every option by hand.**

Yes, the Claude API skill has two commands that you run in Claude Code. Start with `cost-optimize`, which profiles where your tokens go and applies the cost levers in order, beginning with caching:

```text
/claude-api cost-optimize
```

After that, go to the directory containing your evaluation and run `hillclimb`, which searches for a cheaper configuration:

```text
/claude-api hillclimb
```

Keep that order: `cost-optimize` is meant to run before the search. For a result you can rely on, hold out an evaluation split the search never reads and repeat the baseline before the first change.